# Project chats in Claude Desktop on 3P

Claude Desktop on third-party (3P) can give each project a coordinating conversation called a project chat. In it, Claude starts a thread for each piece of work and reads what the threads write. The feature needs Claude Desktop 18.57950.1 or later, tasks that run on the device, and `projectCoordinatorEnabled` set to `true` in the configuration source that applies on the device. The key is off until an administrator sets it.

**Threads.** A thread is a task of the project, and up to five threads of one project work at a time. From version 20.12914.0, a project can exceed five until the threads at work across all projects reach one for each 3 GB of device memory, or six on a device with less than 18 GB.

**Starting mode.** The permission mode of a chat governs when Claude asks before it acts. From version 19.56994.0, a project chat starts in **Auto** where `autoModeEnabled` is `true` and the model can run Auto mode, unless the user has picked another mode for that chat. Project chats that users already have are included. On earlier versions, and where the key is `false` or unset, the starting mode is **Manual**.

**Approvals.** Each thread starts in the mode of the project chat, with one exception: it never starts in **Skip all approvals**. When a thread shows an approval prompt, only the user answers it.

**The web.** Web Search and Web Fetch are available to Claude in the project chat itself from version 20.10192.0, under the same settings as in a task. Earlier versions limit these two tools to the project's threads.